**I handle five clients and my Claude chats are a jumble. I also end up re-explaining the background every time. Is there a better setup? We're on Claude Enterprise.**

Use Projects. This Claude feature organizes conversations by topic, client or workflow, so one Project per client would suit your situation.

Projects also address the repetition, because they maintain context across conversations. The chats inside a client's Project share that context, which a pile of unrelated chats would not give you.

They aren't limited to solo use, either. A Project can be shared with team members, so a colleague who works on the same account can be given access to it.